**Q: I've administered Zscaler for years and mostly care about write operations. Can the Claude plugin create a ZPA access rule, or does it stop at audits?**

It can create one. The Zscaler plugin in the Claude marketplace includes this slash command:

```
/create-access-rule
```

The command creates an access policy rule in ZPA, Zscaler's private access product, for application access control. Its description specifies that the rule is built "with v2 conditions." This fits the plugin's stated scope, which includes creating and managing policies as well as troubleshooting connectivity, auditing security configurations and investigating incidents across the Zscaler ecosystem.